**Two score columns and one question**

Mateo, a freelance developer, evaluates a Claude API prompt that writes code for a client. Each test case yields two numbers: one from a model grader that judges whether the response follows the task, and one from a code grader that checks syntax. The client wants a single figure per case.

The final step in code-based grading merges the two, and a simple approach is averaging them inside `run_test_case`, the Python function that runs one test case:

```python
model_grade = grade_by_model(test_case, output)
model_score = model_grade["score"]
syntax_score = grade_syntax(output, test_case)

score = (model_score + syntax_score) / 2
```

`grade_by_model` is the model grader, and its result holds the number under `"score"`. `grade_syntax` picks the validator for the test case's format and returns 10 for output that parses or 0 for output that doesn't. A model score of 8 with valid syntax gives 9.